Rosa manages a small bookkeeping office where two new hires have started using an AI assistant. One of them trusts every answer it gives, and the other refuses to use it after a single odd reply. Rosa would like both of them to study what such a tool can and can't do before they settle on habits.

Claude Academy, at academy.claude.com, offers a course for this purpose called "AI Capabilities and Limitations". Rosa can find it under Courses on the site, and its address begins with academy.claude.com/courses/ai-capabilities-and-limitations. The course opens with a "Getting started" section, covers Next Token Prediction, Knowledge, Working Memory and Steerability, and closes with a Course Quiz and a completion badge. She sends the course name to both employees.